Reviewing work lands on an organization's own staff once Enterprise Frontier Safeguards is configured for a workspace on Claude Platform: that team, not Anthropic's, receives a Safety Case to review. A newly created workspace on Anthropic-managed storage begins the other way, with Anthropic's reviewers able to examine automated safety findings by default. The setting that differs between the two is Anthropic Human Review, which is never on in a workspace that uses Enterprise Frontier Safeguards.